**Max page size on the Compliance API Activity Feed? And what's the order when timestamps match?**

The `limit` parameter caps how many activities each response holds. It defaults to 100 and goes up to 5,000, so a request for the largest page looks like this:

```bash
curl --fail-with-body -sS \
  "https://api.anthropic.com/v1/compliance/activities?limit=5000" \
  -H "x-api-key: $ANTHROPIC_COMPLIANCE_ACCESS_KEY" \
  -H "anthropic-version: 2026-10-21"
```

Sorting is newest first by `created_at`, the time the activity occurred. When two activities share the same `created_at` value, the activity ID breaks the tie. Anything beyond one response requires fetching further pages.